An HR lead who has saved a useful set of task instructions in Claude, such as one for drafting a new hire's first week, may want colleagues to run it too. Two conditions apply: the account is on a Team or Enterprise plan, and the organization has not switched the capability off. When both hold, the lead can pass the skill to chosen people, for instance fellow People partners, through skill sharing.